Sentry, Linear, and Notion are hosted services that run their Model Context Protocol (MCP) servers behind OAuth. MCP is the protocol that lets Claude Code use tools beyond its built-in set. Connecting one of these services to Claude Code takes two steps: register the server's URL, then sign in through your browser. The URL for a given service is listed in the Anthropic Directory or in that service's own documentation.